`v<N>` is the name format for a non-baseline variant directory in an eval built with the claude-api skill's `/claude-api build-eval` command. A variant is one version of the Claude app being measured. The report builder reads directories called `v1`, `v2` and so on, plus one called `baseline`, and the match must be exact. Any other name, such as `v1-better-prompt` or `variant_a`, is skipped with no warning. When a variant does not show up in the report, its directory name is the first thing to inspect.